A developer who wants to run an application or agent on the Claude API without putting a payment method on Claude Platform may already have funds for it through a subscription. Monthly API credits are part of the Claude Max, Ultra, and Team plans, discounted Team plans among them. The step that unlocks them is connecting the plan to an organization in the Claude Console.